**`accumulated_message`, `finalMessage()` and `get_final_message()`**

`stream.accumulated_message` in Ruby, `stream.finalMessage()` in TypeScript and `stream.get_final_message()` in Python each give the finished response of a turn streamed through the Claude SDK's message thread helper. Message threads are a beta feature that lets later requests send only new messages. All three accessors live on the stream object from `thread.stream(...)`. The C#, Go, Java and PHP SDKs put the finished response on the thread helper instead.

```python
with thread.stream(...) as stream:
    reply = stream.get_final_message()
```